**Which `output-128k` beta header do I add in C# to get really long responses? I assume I also have to move my call over to `client.Beta.Messages`.**

Neither step is needed on Claude 4+ models, where 128k output is native. In the Anthropic C# SDK you stay on `client.Messages` with the non-beta types from `Anthropic.Models.Messages`, and you send no `output-128k-*` beta header. Set the limit on the request parameters:

```csharp
var parameters = new MessageCreateParams {
    Model = "claude-opus-5-6",
    MaxTokens = 128000,
    Messages = [new UserMessageParam { Content = "Write the full report." }],
};
```

Send these parameters through the SDK's streaming path, which is the way to make a long-output request. So the recipe has two parts: `MaxTokens = 128000` and streaming.